**Q: Batch job finished, nothing marked as failed, yet a few rows in our table are blank. We use structured outputs with Claude. Where did they go?**

One thing to check is the stop reason on those results. Models later than Claude 5.5 can stop with `schema_enforcement_failed` in the rare case that a response doesn't match your JSON schema, and in batch results such a response has the result type `succeeded`. Its `content` can be empty, and its JSON can be cut short or absent.

The result type alone therefore doesn't prove a schema match. Read `stop_reason` on each succeeded result and parse the JSON only when it is `end_turn`. Discard the `schema_enforcement_failed` responses and send those requests again from your own code.